`FileUploadParams.File` takes an `io.Reader` holding the content of a Files API upload in the Claude API Go SDK. Wrapping the reader in `anthropic.File()` attaches a filename and a content type for the multipart encoding. A text file such as `upload_me.txt` is paired with `"text/plain"`, and a PDF such as `report.pdf` with `"application/pdf"`.

```go
f, _ := os.Open("./upload_me.txt")
defer f.Close()

params := anthropic.FileUploadParams{
    File: anthropic.File(f, "upload_me.txt", "text/plain"),
}
```